With a few minutes left before a demo, a QA tester named Kofi wants the smallest set of tests that tells him whether the Zoom calls inside the team's Electron app basically work.

The Zoom plugin's Meeting SDK Electron preflight runbook, in Anthropic's knowledge-work-plugins repository, offers three quick probes. First, initialization and authentication must succeed before any attempt to join or start a meeting. Second, the join/start flow should complete once on the target platform without stale state. Third, the core media controls, which are audio, video and share, should respond to the expected events.

Kofi runs them in that order on the platform used for the demo. He confirms that init and auth report success ahead of the join, watches the join finish a single time with nothing left over from earlier state, and then exercises audio, video and share.